Flexibility for both local development and cloud workflows is the benefit that one Claude marketplace listing claims for setting up a pair of Model Context Protocol (MCP) servers. The remote member of the pair is hosted at mcp.prisma.io, while the local member is launched by way of a command:

```
npx prisma mcp
```

Both are configured by the Prisma plugin, which brings Postgres database management to Claude Code.